**Which Claude models did L'Oréal rate highest for directing sub-agents?**

Thomas Menard, Head of Agentic Platform and LAB at L'Oréal, named three successive versions. In the Claude Platform case study on the company he said: "Through our tests, it's been proven that Claude 3.7, then 4 and now 4.5 Sonnet are by far the most capable and advanced models when it comes to drive sub-agents to fulfill the user needs." The sub-agents here are the specialized agents, such as the calculator agent, that Claude coordinates in L'Oréal's conversational analytics system. The ranking is Menard's claim and rests on L'Oréal's own tests as of the case study.